Seasonal staff at an event-planning firm are blocked from certain operations by deny rules in the firm's own authorization service, also called a policy engine, which controls access to self-hosted Claude Managed Agents in place of the built-in roles. The developer assumes those blocks will carry over to release 0.20.0.

They may not. Release 0.20.0 renamed some of the actions that rules allow or deny, and it split others into narrower actions. A rule that denies an old name doesn't deny the new one, so rules written for the old names can grant more access than intended, and they do so silently.

To keep access the same, the developer updates the authorization service before upgrading the servers, adding the new action names to rules and grants and reviewing rules that match by pattern. The old names stay for as long as a rollback is possible.